Regulation or a contract sometimes obliges a company to keep one part of the business walled off from another part's data. A company deploying Claude Enterprise under such an obligation first asks its compliance owner whether an organization boundary, the enclosure around members, groups, settings, and data, meets the requirement. Once that is confirmed, it runs separate organizations divided at the point where isolation is required. This is the split along a data-isolation line.